# Briefing: commits in the Anthropic SDK for Python repository

**Subject:** what CLAUDE.md, the contributor guide of anthropics/anthropic-sdk-python, asks of commits and of the changes that a pull request carries.

**Background.** Most of this SDK is generated from the OpenAPI spec, and a tool called release-please writes `CHANGELOG.md`. Both shape the rules below.

**Commit subjects.** Release-please is driven by Conventional Commits that include a scope. In practice a subject begins with a type and a parenthesised scope, as in `feat(tools):`, `fix(client):` or `chore(internal):`. The changelog sections leave out any subject that has no type.

**Changelog notes.** A change that users can see gets a changelog note, and being a bug fix is no exemption. The guide gives one example of a user-visible change: a different exception type.

**Files to keep out.** A feature branch should not commit `.stats.yml` or any other file that the code generator owns. The guide's reason is that these files conflict with the next codegen push, which is the push of newly generated code.

**Scope of a pull request.** Each pull request holds one logical change. Three kinds of extra are named as belonging elsewhere: unrelated fixes, formatting, and incidental changes to `uv.lock`. A contributor who finds `uv.lock` modified as a side effect of other work therefore leaves that modification out of the pull request.